# Pipeline or Building Blocks? A Decision Guide for single-cell-rna-qc

The single-cell-rna-qc skill in Anthropic's Bio-Research plugin can perform quality control (QC) on single-cell RNA-seq data in two ways. Approach 1 runs the whole pipeline through `scripts/qc_analysis.py`. Approach 2 assembles a workflow from the functions in `scripts/qc_core.py` and `scripts/qc_plotting.py`. The starting assumption that the skill gives Claude is Approach 1, set aside when the user brings specific custom requirements or explicitly requests non-standard filtering logic.

**Choose `qc_analysis.py` when:**
- The QC is standard, thresholds may be adjusted, and every cell is filtered the same way.
- Multiple datasets need batch processing.
- The goal is a quick exploratory analysis.
- The user wants a "just works" solution.

**Choose the modules when:**
- Steps must be skipped or reordered, or subsets need their own thresholds.
- The logic is conditional, such as treating neurons differently from other cells.
- Only part of the workflow should run, for instance metrics and plots with no filtering.
- QC has to fit into a larger pipeline.
- The criteria go beyond what the command-line parameters support.

To import the modules, run from the `scripts/` directory or add `scripts/` to `sys.path`.

**A case that calls for Approach 2.** One of the skill's examples sets separate cutoffs on `pct_counts_mt`, the mitochondrial percentage. Neurons tolerate a higher value and get a cutoff of 15, while other cells get a stricter 8. The code assumes that `cell_type` metadata already exists in `adata.obs`.

```python
adata = ad.read_h5ad('input.h5ad')
calculate_qc_metrics(adata, inplace=True)

neurons = adata.obs['cell_type'] == 'neuron'
other_cells = ~neurons

neuron_qc = apply_hard_threshold(adata[neurons], 'pct_counts_mt', 15, operator='>')
other_qc = apply_hard_threshold(adata[other_cells], 'pct_counts_mt', 8, operator='>')
```